Planning next year's roadmap, the lead of an insurance-quote chatbot asks how long the team can keep calling Claude Opus 4.5 (`claude-opus-4-5-20251101`). A colleague at another company named a date, but that colleague may reach the model through a different platform. The answer depends on who operates the platform. On Anthropic-operated platforms, Claude Opus 4.5 is deprecated, and Anthropic's Model deprecations page gives the retirement date and the recommended replacement. Partner-operated platforms do not have to follow that date, because each sets its own retirement schedule. The lead should first establish which kind of platform the chatbot uses, then take the date from Anthropic in the first case or from the partner in the second.